Grouping Claude Code usage by subscription needs three buckets when the data comes from the Claude Code Analytics API: `enterprise`, `team`, and one for records that have none, which show `null`. Parsing code should accept the null value as a normal outcome. Whatever the value, records from this Admin API cover only usage authenticated against your Claude Console organization. The dimension that holds the reported value is `subscription_type`.